Oluwaseun's import job fails on its first line of parsing. He assumed that a request for his organization's members would return a bare JSON array, and his code tries to loop over the response body directly.

The Claude API's List Users endpoint, `GET /v1/organizations/users`, returns an object with four fields. The members sit in `data`, an array of `OrganizationUser` objects. Beside it are `first_id` and `last_id`, each a string or null, and `has_more`, a boolean.

```json
{
  "data": [
    {
      "id": "user_01WxYzAbCdEfGhJkMnPqRsTu",
      "added_at": "2024-10-30T23:58:27.427722Z",
      "email": "user@example.com",
      "name": "Jane Doe",
      "role": "admin",
      "type": "user"
    }
  ],
  "first_id": "first_id",
  "has_more": true,
  "last_id": "last_id"
}
```

He loops over `data` instead, types the two ID fields as nullable, and uses them with `has_more` to page through the rest.